Rafael improved the prompt of a translation helper agent, yet the lead agent at his publishing house keeps calling the older edition. He left the version unspecified and assumed it would track the newest.

With `anthropic_beta_bedrock_agent`, the Anthropic Terraform provider's resource for a Managed Agents agent on Amazon Bedrock, an omitted `version` in `multiagent.coordinator.agents.agent` stays at whichever version was latest when the agent was added. Removing a `version` keeps the current one. An omitted version moves to the latest when `id` or the entry's position in a list changes. To follow new versions, Rafael sets it to the helper's own `version` attribute:

```terraform
agents = [{
  agent = {
    id      = anthropic_beta_bedrock_agent.translator.id
    version = anthropic_beta_bedrock_agent.translator.version
  }
}]
```

Any value he specifies must be at least 1.